**Practice exercises: predict what happens to the Safety Case**

Each scenario involves Enterprise Frontier Safeguards, a beta feature. Anthropic writes a Safety Case file to the team's Case bucket to ask for an investigation of some messages, and the team replies with a response file in `review-responses/`.

**Exercise 1.** Priya uploads a valid response for `rvc_01Hq3Zt8KpWv5NcR2yLbXs7D` and watches that response file for a change. Is she watching the right file?

*Answer.* No. When Anthropic reads a valid response, the file it rewrites is the Safety Case file under `review-cases/`, where `status.type` becomes `closed`. She should reread that one.

**Exercise 2.** Shortly after uploading, Priya realizes she sent `no_violation` when she meant `violation`. The Safety Case file still says `open`. Can she correct it?

*Answer.* Possibly, and she should act at once. A response file can be replaced until Anthropic reads a valid one. Her first file is valid, so if Anthropic reads it before the replacement lands, `no_violation` is what counts and it can't be changed.

**Exercise 3.** The next day, the file shows `closed`, with `status.reason` set to `null`. Her organization is on Claude Platform, and she wants to know why the Safety Case closed. Where does she look?

*Answer.* She reads the Safety Case through the Safety Cases API, which always supplies a reason. The `null` in the bucket's copy can appear even when Anthropic holds her response.

**Exercise 4.** A different closed Safety Case file has `status.reason.type` equal to `responded`. What has the team learned?

*Answer.* Anthropic has received the team's response.